Artifacts in a Claude Team or Enterprise organization data export, which is run from the Primary Owner's account, are listed as links and not as copies. This applies to the artifacts of a user who was removed from the organization. The person reading the export may not be able to open private artifacts, and the links stop working once the user's account is deleted.